**Q: I'm poking around Anthropic's healthcare repo on GitHub. Does the clinical trial protocol skill cover the day-to-day running of a trial, like monitoring and record keeping, and can I use what it writes as is?**

It covers those topics. In the clinical-trial-protocol skill in anthropics/healthcare, the Step 4 reference file, `04-protocol-operations.md`, tells Claude to write protocol Section 10.7 Clinical Monitoring (about 40 lines), Section 10.8 Quality Assurance and Quality Control (about 40 lines) and Section 10.9 Data Handling and Record Keeping (about 60 lines).

You should not treat the output as final. The skill's README says the generated protocols are preliminary only, do not constitute FDA or institutional review board (IRB) approval, and require professional consultation.